How a new Claude Enterprise plugin shows up on the Compliance API Activity Feed depends on how it arrived. Uploads, whether made in claude.ai or with the Plugins API, and accepted requests to publish produce `claude_plugin_created`. A Git synchronization that creates a plugin skips that event. It yields only the event that marks any stored version, attributed in this case to a `system_actor`, so tracking Git-created plugins means watching `claude_plugin_version_created`.